Some code paths in a tax-season appointment scheduler run only a few weeks a year. After moving its Claude API calls to the `anthropic` Python SDK 1.x, the maintainer worries that a forgotten old-style call is hiding in one of them, out of reach of the tests.

A type checker such as `pyright` or `mypy` suits this problem: with 1.x installed, nearly every missed call site shows up as a type error. Removed arguments are one kind of leftover to hunt for, as in this 0.x call:

```python
result = client.messages.parse(..., output_format=Order, stream=True)  # stream= is gone in 1.x
```

If the project has a checker configured, the maintainer runs it and works through the errors. "Nearly every" is not all, so repeated code searches and `python -m compileall -q <scope>` remain part of verification.